**The post-exchange message in Linked billing**

The post-exchange message is what your product shows a customer once the authorization code has been exchanged at `auth.claude.com`. In Linked billing, a beta feature of Claude Platform OAuth, it should say that the customer is linked and stop there. It should not say that billing is active. A Claude organization is able to finish linking before Anthropic can bill it, for example when billing hasn't been set up yet. Requests billed to such an organization can be refused with `user_profile_not_billable`.